**`mcp_tool_listing` as the reused tool list**

`mcp_tool_listing`, the response block that records an MCP connector server's tools, also serves as input on later turns. When a client returns the assistant message exactly as received, block included, the Claude Messages API takes the tool list from it and does not query the server again. The follow-up request has to keep both beta headers, `inline-tools-2026-09-15` and the chosen `mcp-client` header. A developer who prefers to set the list directly can pin the MCP server's tool list. Adding an MCP server mid-conversation is in beta.